Developers who already know the OpenAI SDK's interface can use Claude through that same surface instead of calling the Claude Messages API directly. The Anthropic offering that allows this is named OpenAI SDK compatibility. One limit comes with the choice: it is grouped with libraries and integrations, alongside the Apple Foundation Models Swift package, and the members of that group are not general-purpose Messages API clients.